Before he suggests a new add-on to his team, a product manager wants to know whether anyone has confirmed who is behind it. He is looking at Stack Internal, a plugin in the Claude marketplace made by Stack Exchange, Inc., and he wonders how to read the label near the top of its listing.

That label is the developer tier, and for Stack Internal it reads Verified. The marketplace explains the tier in one sentence: "Verified plugins come from developers whose identity Anthropic has verified." The statement concerns the identity of the developer, and Anthropic is the party that did the verifying. He can tell his team that Stack Internal has the Verified developer tier, meaning that it comes from a developer whose identity Anthropic has verified. A "Learn more" link sits beside the explanation on the listing.